Chiamaka's configuration publishes the address where her organization's webhook events are delivered, so an integrations colleague can look it up. After an upgrade, the run fails with "Output refers to sensitive values".

Anthropic Terraform provider 0.2.0 (2026-12-15) marked the `url` of `anthropic_beta_organization_webhook`, and of its two data sources, as sensitive, because that address can carry a credential. The release lists this as a breaking change. Plans now show the address as `(sensitive value)`, and a root module output that passes it on fails with that message until the output itself is marked sensitive.

Chiamaka fixes it by adding one line to the output:

```hcl
sensitive = true
```

The same line is needed if a root module output takes the `url` from either of the two data sources instead of the resource.